**Engineering newsletter: catching up on the November 2026 model release**

On November 9, 2026, Anthropic released Claude Fable 5.2, which holds the status Active (latest). For anyone who missed it, here are the points our teams have asked about.

*Support horizon.* Claude Fable 5.2 won't be retired sooner than November 9, 2027, one year after its release. Roadmaps can treat that as the earliest possible date.

*What it knows.* Release date and knowledge date are separate things. The reliable knowledge cutoff marks the date through which a model's knowledge is most extensive and reliable. For Claude Fable 5.2 it is June 2026, and the training data cutoff is the same month. Claude Haiku 5.5 shares the June 2026 reliable cutoff, while Claude Opus 5.6 and Claude Sonnet 5.6 extend to October 2026. A feature that depends on events from late summer 2026 should supply that material to Claude Fable 5.2 in the prompt.

*What it accepts.* Requests to Claude Fable 5.2 may contain text and images, and responses are text. A scanned diagram can go in, and a written explanation comes back.

*The sibling model.* Several people noticed the name Claude Mythos 5.2. It offers the same capabilities as Claude Fable 5.2 and shares its specifications and pricing. The difference is who may use it: only organizations verified through Anthropic's verification programs, of which the Cyber Verification Program is one example. An organization that wants access applies to the program covering its use case or contacts its account team.